**Where does the "2 years" retention figure come from? I saw it mentioned and can't square it with ZDR.**

That figure covers flagged content, and it applies whichever data handling arrangement you have. With zero data retention (ZDR) or HIPAA readiness in place on the Claude API, Anthropic may still retain data in two cases: when the law requires it, and when Anthropic's automated trust and safety systems have flagged it. If a chat or session is flagged, its inputs and outputs may be kept for up to 2 years.

This fits how ZDR is defined. It stops prompts and responses from being stored at rest after the API response returns, except where needed to comply with law or combat misuse.